Seeing which campaigns produced a deal takes sales records and marketing data together. A Claude user who wants that view can link their customer relationship management (CRM) system, their ad accounts and Google Analytics 4 to Claude by way of Windsor.ai. The Claude marketplace plugin that makes these connections is called Windsor.ai for CRM & Pipeline.